**`server_tool_use`, `tool_use` and `container` in a paused response**

A `server_tool_use` block named `code_execution` holds Claude's Python in `input.code`. In Claude API programmatic tool calling, it arrives when that code calls a client tool and the API pauses. Alongside it come a `tool_use` block whose `caller.tool_id` equals the first block's `id`, a `container` object with `id` and `expires_at`, and `stop_reason: "tool_use"`.

```json
{
  "role": "assistant",
  "content": [
    {
      "type": "server_tool_use",
      "id": "srvtoolu_abc123",
      "name": "code_execution",
      "input": { "code": "..." }
    },
    {
      "type": "tool_use",
      "id": "toolu_def456",
      "name": "query_database",
      "input": { "sql": "<sql>" },
      "caller": { "type": "code_execution_20260120", "tool_id": "srvtoolu_abc123" }
    }
  ],
  "container": { "id": "container_xyz789", "expires_at": "2026-01-20T14:30:00Z" },
  "stop_reason": "tool_use"
}
```